# Specification: the sandbox image for per-session containers

**Scope.** This image runs once for each session of a self-hosted Claude Managed Agents environment. Some sessions attach memory stores and some do not. A script spawned by `ant beta:worker poll --on-work` launches it.

**R1. Entrypoint.** Two entrypoints exist for a per-session container: `ant beta:worker run` and `EnvironmentWorker(...).handle_item()`. The image uses the second.
*Rationale:* the `ant` CLI worker does not mount memory stores, so `handle_item()` is mandatory whenever a session attaches them. The CLI entrypoint remains an option for an image that serves only sessions without stores.

**R2. Language.** The entrypoint is written with the Python, TypeScript or Go SDK.
*Rationale:* only those three materialize stores. No FUSE mount is supplied here, as Anthropic does for cloud sessions. The SDK worker downloads a working copy and keeps it synchronized, through `handle_item()`, `handleItem()` or `HandleItem()` depending on the language.

**R3. Minimum versions.** The image pins Python SDK 1.5.0, TypeScript SDK 0.125.0 or Go SDK 1.72.0 or later. A CLI-based variant needs `ant` 1.32.0 or later.
*Rationale:* from these releases the worker runs on the per-session secret with no environment key. If a worker error requests that key, operators verify the version and the secret and do not add `ANTHROPIC_ENVIRONMENT_KEY`, which reaches every session in the environment.

**R4. Secret delivery.** The launching script reads the work-item JSON on stdin, extracts the credential with `jq -r '.secret // empty'` and passes it in as `ANTHROPIC_WORK_SECRET`.
*Rationale:* `--on-work` does not set that variable. The script gives the value to that session's sandbox only and keeps it out of all logs.